An operations lead at a design agency on Claude's Team plan rolled out a packaged client-brief workflow last quarter. To learn whether anyone uses it, she has been polling colleagues in chat and tallying the replies in a spreadsheet.

The workflow is a skill, a directory of instructions, scripts, and resources that Claude loads for a specific task, and its page in the Claude apps may already hold the numbers. On Team and Enterprise plans, a skill's page can show **Adoption** and **Activity** figures for how much the organization has used the skill. When she opens the skill from her own list, at https://claude.ai/customize/skills/yours in claude.ai, the page can also show a **You** figure covering her own runs, which she can read next to the organization's figures.